**Two admins, one wrong MCP tunnel value, different steps**

Two administrators can fix the same wrong domain on Claude Enterprise MCP tunnels and still run different commands. One checks a certificate and applies the change, while the other removes the stored domain and runs the setup component again. What separates them is the origin of the server certificate: the first supplied it, and setup issued it for the second. Neither should borrow steps from the other's procedure. Once the corrected domain or ID is deployed, each confirms the result with a tool call through the tunnel.